**"Answered by backup model" badge goes missing**

*Our chat UI shows a badge when a fallback model replies instead of `claude-fable-5-2`. It keys off `fallback` content blocks from the Claude API's beta `fallbacks` feature, and some turns lack the badge. Why?*

Those blocks mark switch points only, and sticky turns (from the feature's sticky routing) carry none. They're therefore an incomplete served-by signal. The one that covers sticky turns lives in usage data: an entry of type `fallback_message` in `response.usage.iterations`. In TypeScript:

```typescript
const fallbackRan = (response.usage.iterations ?? []).some(
  (entry) => entry.type === "fallback_message",
);
const showBadge = fallbackRan && response.stop_reason !== "refusal";
```

Keep the `stop_reason` half of the check, because the fallback model can itself refuse.